**Q: I'm new to self-hosting Claude Code. My runner shut down without me touching it, and the last thing in the log mentions "drained." Did it crash?**

If the line reads `[runner:exit] account workload drained — exiting`, it didn't crash. The runner is the process that executes Claude Code cloud sessions on your own host, and it is designed to exit once it has no session running anymore. That message is how it reports the condition. Start the runner again to serve another session. One exception: if the exit followed a session that failed to start, fix that cause before you restart. Self-hosted environments are in public beta and available on Team and Enterprise plans.